# Worked Example: "Joining meeting timeout" in the Zoom Meeting SDK

A developer reports that a web page built on the Zoom Meeting SDK shows "Joining meeting timeout". This walkthrough applies the forum-questions reference from the partner-built Zoom plugin in Anthropic's knowledge-work-plugins repository.

**Routing comes first.** The reference asks for the platform (Web, Android/iOS, Windows/macOS or Linux headless), the web integration (Client View or Component View), the join type (join as participant or start as host), the available auth inputs, and the full error code or message with the SDK version. Suppose the answers are Web, Client View and joining as a participant.

**The signature is examined.** The reference calls signatures the most common root cause of Meeting SDK problems. The developer confirms that the signature is generated server-side only and that the SDK Secret never appears in browser code, a rule that also covers mobile clients. The typical mistakes are checked next: non-digit characters in the meeting number, which should be stripped, an `exp` payload field that is too long or too short, clock skew between client and server, and REST API OAuth or JWT app-type tokens confused with the Meeting SDK signature.

**The web checklist follows.** It covers this timeout as well as "Join meeting failed" and "Browser doesn't support gallery view". The developer confirms:

- `crossOriginIsolated` / SharedArrayBuffer requirements, if the page uses features that need them
- HTTPS with correct COOP/COEP headers, when required
- that ad blockers, CSP or corporate proxies aren't blocking Zoom assets
- the casing of the password parameter

Because this page uses Client View, the last check is concrete: the correct spelling is `passWord`, with a capital W.